**I turned on citations in the Claude API and the answer came back in several pieces, some without any citation. Is something broken?**

Nothing is broken. With citations enabled, the API splits Claude's answer into text blocks, each carrying part of the wording. A block that uses your document also has a `citations` list, while other blocks have none. A Python example for "Can I return a blender I already opened?":

```python
[
    {"type": "text", "text": "Yes. "},
    {
        "type": "text",
        "text": "You can return an opened blender within 15 days",
        "citations": [
            {
                "type": "char_location",
                "cited_text": "Opened blenders can be returned within 15 days. ",
                "document_index": 0,
                "document_title": "Returns policy",
                "start_char_index": 47,
                "end_char_index": 95,
            }
        ],
    },
    {"type": "text", "text": "."},
]
```

Only the middle block draws on the policy, so only it carries a `citations` list.